Tomás inherited two plugins from a coworker who changed teams. He believes one was sent to the Claude directory a month ago, yet nobody has heard back. The other seems inactive, and he wonders whether it needs attention.

He opens both from **Submissions** in the Claude directory developer portal at claude.ai/directory/manage. The first plugin bundle shows **Draft**, which explains the silence: nothing has been sent to Anthropic yet. The next move belongs to him, and he makes it by selecting **Continue submission**.

The second plugin bundle shows **Withdrawn**. For a plugin bundle, that status means nothing is under review and nothing is listed in the directory. Nobody needs to act on it, neither Tomás nor Anthropic.